**Getting a single migration deadline across multiple company domains**

A company with three email domains can give everyone with a personal Claude account the same migration deadline, provided it verifies all three before starting. Verifying and claiming them one after another would instead take three separate claims, run in sequence, each completing a 30-day window before its successor begins. For that reason a Claude Enterprise organization onboarding several domains should, where it can, complete verification for all of them first and then initiate one domain claim.